Claude's earlier reply does not get sent back as part of your prompt when it is displayed in the external editor that `Ctrl+G` opens in Claude Code. The reply is shown as `#` comment lines for reference, and saving removes them. What Claude receives is the text written beneath the marker line `# ─── Write your reply below this line ───`. This layout appears when the global config key `externalEditorContext` is turned on in `~/.claude.json`.